A few sentences, a call transcript, SOPs (standard operating procedures) or an export can each serve as the first evidence about a company in FDE App, a plugin in the Claude marketplace. Its listing says that one component takes this evidence, handles setting up the company and shows a first useful result. That component is named "start".